**We call Claude over raw HTTP from one service and through Bedrock's InvokeModel from another. How does each opt in to system messages that expire after a turn?**

Turn-scoped system messages (`role: "system"` with `clear_at: "next_user_message"`) are in beta, and both services need the value `mid-conversation-system-clear-at-2026-08-21`. Only its location differs. On the Claude API, send it in the `anthropic-beta` header:

```text
anthropic-beta: mid-conversation-system-clear-at-2026-08-21
```

For InvokeModel on Amazon Bedrock (`bedrock-runtime`), put it in the request body's `anthropic_beta` array instead:

```json
"anthropic_beta": ["mid-conversation-system-clear-at-2026-08-21"]
```

If the value is missing, the `clear_at` field is rejected with an error like `messages.3.clear_at: Extra inputs are not permitted`. On `bedrock-runtime`, mid-conversation system messages work through InvokeModel only, not Converse.